**The call path in the crm-autopilot skill**

Anthropic's small-business plugin, kept in the GitHub repository anthropics/knowledge-work-plugins, contains a skill named crm-autopilot. Among the skill's reference files is log-call-happy-path.md, a worked example of its call path, which is the route taken when a user wants a finished calendar meeting recorded in HubSpot, the CRM the example uses. The scenario includes one complication: an attendee on the invite is not yet a HubSpot contact. The people, company and deal that appear in it are invented sample data.

The user's whole request is "Log this call." The example handles it in six steps, in this order: identify intent, gather context, resolve contact and deal, execute, approval gate, and report.

The first two steps deal with what the request leaves unsaid. No event is named, so the skill falls back to the most recent completed meeting in the last 24 hours. That choice is an inference rather than something the user stated, and so the example has Claude name the meeting and wait for the user's confirmation before going further.

Step five, the approval gate, treats the two writes to HubSpot differently. Creating the missing contact is announced to the user before anything is written. The call activity, meaning the HubSpot record of the call, is written inline, because the user explicitly asked to "log this call".